**Can a permission policy gate the start of a run?**

No. In Claude Managed Agents (beta), permission policies govern the tools called by the agents inside a workflow run, and the act of starting that run falls outside them. The decision to launch one of these background multi-agent programs rests with the session's agent, and developers have no dedicated request for it. Your influence comes through wording: state when a run should be used, either in the agent's system prompt or in the `user.message` that describes the task. Runs need the `multiagent_20261001` type, which Amazon Bedrock doesn't accept.